**No error, no titles. I set `display` to `"titles"` and included the beta on a normal, non-streamed Messages API call. What's missing?**

Streaming. Thinking titles (short lines describing what Claude is working on as it thinks, currently in beta) need three things on the Messages API: a streamed request, `thinking.display` set to `"titles"`, and the `thinking-display-titles-2026-12-01` beta header. When a request doesn't stream, the API handles `"titles"` as `"omitted"`, which explains the silence. Dropping the header fails differently, with a 400 error.

This Python SDK call has all three:

```python
client = anthropic.Anthropic()

with client.beta.messages.stream(
    model="claude-opus-5-6",
    max_tokens=16000,
    betas=["thinking-display-titles-2026-12-01"],
    thinking={"type": "adaptive", "display": "titles"},
    messages=[
        {"role": "user", "content": "Plan a garden irrigation layout in four steps."}
    ],
) as stream:
    for event in stream:
        match event.type:
            case "thinking":
                print(event.thinking, end="", flush=True)
            case "text":
                print(event.text, end="", flush=True)
```